A coach preparing a school team for a national contest can prove upper bounds, but her students stall whenever they must build the example that reaches the bound. She wants a short list of building ideas to teach.

The math-olympiad skill, part of the math-olympiad plugin in the GitHub repository anthropics/claude-plugins-official, ships such a list. It is the reference file `known_constructions.md`, titled "Construction Patterns", at `plugins/math-olympiad/skills/math-olympiad/references/known_constructions.md`. It collects methodological patterns for finding optimal constructions, and it covers three: spread vs cluster, which questions whether the symmetric arrangement is really the best; the moment curve for distinctness, which supplies vectors of which any k are independent; and recognizing √n structure from brute-forced small cases. The plugin, a competition math solver with adversarial verification, installs with:

```
/plugin install math-olympiad@claude-plugins-official
```